"Can we keep our RSA root?" asks the lead engineer at a car rental company. The team made a 3,072-bit RSA root solely for giving Claude access to its fleet-availability tools and would rather not generate another.

For an MCP tunnel in Claude Enterprise, the answer turns on the certificate option, because the key rule for the certificate authority (CA) differs between them:

| Option | Allowed CA key |
| --- | --- |
| **Your own CA** | ECDSA only, with no passphrase |
| **Your own server certificate** | RSA (2,048 bits or larger) or ECDSA |

The 3,072-bit RSA key qualifies under **Your own server certificate**. Under **Your own CA** it doesn't, and the team would need an ECDSA root whose key has no passphrase. Any ECDSA CA key must use the named curve P-256, P-384, or P-521.